A grants officer at a conservation nonprofit created a label called **Cost code** in claude.ai, and the developer writing the monthly spend script is about to paste that text, capital letter and space included, straight into the request.

The Usage and Cost Analytics API expects the tag key instead. For a project tag, which is a label on a claude.ai project, the key comes from the tag's name on the tags page under **Organization settings** in claude.ai. The name is written in lowercase, with an underscore for each space, so **Cost code** becomes `cost_code`. In a Python request, the key goes between the brackets, and `claude_project` stays as written:

```python
group_by=["claude_project_id", "tags.claude_project[cost_code]"]
```

Reporting by project tag is a beta feature for Claude Enterprise organizations only, with the beta header `analytics-usage-cost-2026-08-24`.